**I want Claude to study the algorithm in a bundled script, not execute it. Possible in an Agent Skill?**

Yes. An Agent Skill, the `SKILL.md` instructions and bundled files that Claude loads for a task, can use a script in two ways, and the sentence that mentions the script should make clear which one you intend. Compare these two lines:

```markdown
Run `analyze_form.py` to extract fields
```

```markdown
See `analyze_form.py` for the field extraction algorithm
```

The second is the one you want. "See" points Claude to the file as reference material, which suits complex logic. The first asks for execution and is the most common case. Running is preferred for most utility scripts, so save the "See" wording for scripts whose logic Claude actually has to read.